**The `thinking` request parameter on Claude 4.6 and later**

The `thinking` parameter of a Claude Messages API request, given the value `{"type": "adaptive"}`, makes thinking available on a Claude 4.6 or later model that has it off by default.

```json
"thinking": {"type": "adaptive"}
```

Defaults differ by model. `claude-opus-5-6` has thinking on already, so a request to it can rely on thinking without the parameter. Thinking tokens count toward `max_tokens` and are billed as output, which matters when choosing the limit for a request that uses this setting.